**Pairing session: two developers read a Claude memory tool log**

Priya had enabled the memory tool, which gives Claude 4 and later models persistent files, and opened the log with Tomás.

*Tomás:* The user wrote only "Help me respond to this customer service ticket." Why is the first call a `view` of `/memories`?

*Priya:* With the tool enabled, Claude checks its memory directory on its own before it starts a task. Our application ran the request and returned a listing.

*Tomás:* I see lines like `4.0K\t/memories` and `2.0K\t/memories/refund_policies.xml`.

*Priya:* Each one is a size, then a tab, then a path. We follow the format of Anthropic's example: at most 2 levels deep, with hidden items and `node_modules` left out. The listing showed two files, `customer_service_guidelines.xml` and `refund_policies.xml`.

*Tomás:* The next call uses `view` again. I expected a different command for opening a file.

*Priya:* One command covers both, and the path decides the result:

```json
{
  "type": "tool_use",
  "id": "toolu_01D5E6F7G8H9I0J1K2L3M4N5",
  "name": "memory",
  "input": {
    "command": "view",
    "path": "/memories/customer_service_guidelines.xml"
  }
}
```

A directory path requests a listing, and a file path like this one requests the contents. Our reply began with "Here's the content of", the path and "with line numbers:", and then gave the lines, each preceded by its number and a tab.

*Tomás:* And after that?

*Priya:* Claude had the stored rules, such as "Always address customers by their first name" and "Use empathetic language". It offered to craft a response based on those guidelines and asked for the ticket details.